# Five mistaken beliefs about connections in the Anthropic Java SDK

**"A big `maxTokens` value only affects output length."** It also matters for the connection. A non-streaming call to the Claude API returns its answer in one piece, and some networks drop a connection that sits idle for a certain period. The request can then fail or time out with no response from Anthropic. Streaming, in which the response arrives incrementally, is the recommended approach for longer-running requests.

**"The SDK's keep-alive makes that problem disappear."** The Java SDK does ping the API periodically so that the connection stays alive. The pings lessen the damage from networks that close idle connections, but they don't remove it. Pairing a large `maxTokens` with a non-streaming call remains something to avoid.

**"One default limit applies to everything."** There are two. Ten minutes is the default timeout for a non-streaming request. A stream that has begun fails when 5 minutes go by without any data.

**"A timeout can't interrupt a stream that is still delivering data."** A timeout for the whole request can. With `Duration.ofSeconds(30)` as the `timeout`, any stream lasting longer than 30 seconds is ended, however steadily data is arriving. The limit that concerns only time without data is the read limit, built with `Timeout.builder().read(...)`.

**"The HTTP status alone determines whether a request is resent."** The status is consulted only when the response lacks an `x-should-retry` header. If the header arrives with `true` or `false`, the Java SDK follows that value in place of the status.